**Q: I added `~/Documents` to our Claude for Government workspace folder list, but Windows staff whose Documents folder lives in OneDrive still can't select it. Why?**

In the **Allowed workspace folders** setting, which decides the folders members can pick as a Claude Desktop project folder, `~/Documents` on Windows means the local Documents folder in the user profile. It does not refer to a Documents folder that has been redirected to OneDrive. To reach the redirected one, use a variable such as `%OneDriveCommercial%` or `%OneDrive%` in the entry.

For Code sessions and other work that creates many files, consider also listing a local folder that is not synced, such as `~/ClaudeWork`.